Both styles of authorization request, the standard one that uses the query string and the pushed one that uses a request body, stay available to an app without a client assertion. That holds for signing in with Claude, a feature in beta whose behavior can change. An app in this position sends a single client authentication parameter, `client_id`, whichever style it picks. Such an app is called a public client.